Managed model settings don't always have the final word in Claude Code. On a platform that embeds Claude Code, the host's model configuration can win over them. The administrator's managed `availableModels` allowlist still applies in that case, and gives way only if the host provides its own allowlist. A host platform gets this precedence by setting `CLAUDE_CODE_PROVIDER_MANAGED_BY_HOST`.